**Q: I figure more thinking is always better, so I'm planning to run Claude Code at `max` effort for everything. Any reason not to?**

Yes. The `max` effort level may show diminishing returns and is prone to overthinking, so test it on your own tasks before adopting it broadly.

Claude Code's `max` level has a narrower purpose than everyday use: hard problems that you want Claude to work through without you, such as finding security vulnerabilities. For most coding tasks, the model's default level is the suitable choice, and every effort level trades token spend against capability.

To try it on one hard problem, run this in a session:

```
/effort max
```

When you pick `max` in a session, it applies to that session only.